**Q: I was about to write my own loop in Java that notices when Claude's turn ends early and carries on from there. Before I do that, is there anything built into the SDK?**

There is. Version 3.27.0 of the Anthropic Java SDK, released on 2026-12-22, added `BetaAutoResumeInterceptor`, a client-side interceptor that resumes a turn that stops early. It lives in the client, so check it out before building your own resume loop.

That release also added a related ability in threads: a turn can be resumed from its token. Both arrived in the same version as the SDK's support for resumption, which uses the `resumption-2026-10-08` beta, so upgrade to 3.27.0 or later to use them.